Why check the tenant a second time when the issuer URL already pins your Microsoft Entra tenant? In Workload Identity Federation for the Claude API, the issuer record might be changed at some later point, and the configuration can drift as a result. A tenant match inside the federation rule guards against that drift and serves as defense in depth. Add it by setting `claims.tid` in the rule's `match` block to your tenant ID.